**Where code execution runs (as of October 2026)**

Code execution, the Messages API server tool that lets Claude run the Python it writes in a container, runs in four places as of October 2026: the Claude API, Claude Platform on AWS, the Claude models on Google Cloud that Anthropic manages, and Microsoft Foundry deployments hosted on Anthropic. The last two carry conditions. On Google Cloud the listing covers models that Anthropic manages, and on Microsoft Foundry it covers deployments that are hosted on Anthropic.